A blackboard architecture is a collaborative multi-agent pattern built around a shared knowledge repository. All of the AI agents in the system can read from this central repository and write to it, so it acts as their collective memory. Anthropic's "Building Effective AI Agents" guide describes it in its chapter on common architecture patterns as one of three variations of collaborative systems, the others being group chat orchestration and event-driven coordination.